Aiko manages a product that books appointments, and her prototype keeps stumbling when scheduling data arrives as records inside records inside records. She is curious whether any company has reported a model handling that kind of input well.

Lindy's team reported exactly that, according to Anthropic's case study of the company. Lindy is an automation platform for building AI agents, and it implemented Claude Sonnet 3.5 as its default model. The team found Claude particularly strong at handling deeply nested data structures that require nuanced reasoning. Two areas stood out: calendar handling and natural language conditions, meaning conditions expressed in everyday language. Other models had struggled in both areas, and on Lindy's platform both became Claude's strengths. The observation comes from Lindy's team and describes their experience with their own agent workflows.